Sales reps at a software company build client decks with Claude in PowerPoint, and their link to the customer-records tool now fails with "refused the credentials it was sent (HTTP 401)". The administrator set that link up in the Enterprise Admin Console.

The company runs the Claude for M365 add-ins through a third-party platform, and the tool is a connector, an MCP server. The message means the add-in tried to connect without a user sign-in and got `401` back. For a server from the Enterprise Admin Console, the administrator first checks that the entries under "Headers" are still valid on the server.

If the server needs a credential, she sets "OAuth" to "Auto-register (dynamic client registration)" so that members sign in. That choice carries a condition: the server must then meet the add-in's OAuth sign-in requirements.